**How often do I have to tell Claude Tag to handle requests in our IT help channel? Daily? Per request?**

Once. A single message sent in the IT help channel assigns Claude Tag the job. From then on, Claude answers each new request in its thread, asks the requester for anything missing, and passes whatever it cannot resolve to the owner. Before sending that message, check the channel's history for two things: who the owner is and where the policies are kept. If the history does not show them, add both to your message. The setup also assumes that the IT knowledge base and the ticket queue are connected to the channel and that proactive replies, which let Claude respond without being tagged, are on.